The IT generalist at a chain of music schools administers one of the company's two Claude API organizations, and both are already linked in Anthropic's Verification Portal, the site for applying to programs. A scheduling-software vendor has sent a link to apply for zero data retention or Enterprise Frontier Safeguards (EFS, in beta), and she wants to submit it herself.

She needs more access first. An application from a vendor's link requires the Organization Admin role in the company's organization on the Claude API and in every organization already linked to it in the portal. An individual account can't apply at all.

Two email rules apply as well. She signs in with a work address on the company's domain, and the security contact she names must be on that same domain and reachable 24/7.